**"Generate an AI policy": the warning about review schedules**

"Generate an AI policy" is a Claude Academy use case in which a nonprofit asks Claude to draft an organization-specific AI usage policy covering data privacy, appropriate use cases, staff guidelines and ethical considerations. Among its tips is a warning that the AI landscape changes rapidly. For that reason, a policy drafted with Claude should not depend on a fixed review schedule alone. The annual review written into the draft stays in place, and the organization adds triggers that prompt interim updates between those yearly reviews.